Amazon Bedrock (`bedrock-mantle` and `bedrock-runtime`) and Claude Models on Google Cloud (Google managed) place parallel limits on Resumable Messages, which is in beta on both and not available in AWS GovCloud. Batch work is excluded on each: a request in an Amazon Bedrock batch inference job or a Google Cloud batch prediction job gets no resumption token and can't send one. Neither platform has message threads. They differ in token scope, which is the AWS account on Amazon Bedrock and the Google Cloud project on the Google managed platform.